**Q: I assume every change to the Zoom plugin for Claude needs a GitHub issue first, even a typo fix. Right?**

No. The contribution process for the Zoom plugin in anthropics/knowledge-work-plugins depends on the size of the change. For small changes such as typos and clarifications, you fork the repository, make the edit, and submit a pull request with a clear description.

The issue-first step applies to larger changes, such as new use cases or new skills. Those follow five steps:

1. Open an issue to discuss the proposed change.
2. Fork the repository.
3. Create a feature branch.
4. Follow the skill format guidelines in the plugin's `CONTRIBUTING.md`.
5. Submit a pull request.